The `view`, `str_replace`, `insert`, `delete` and `rename` commands of the Claude API memory tool each have a recommended error for a missing path, returned by your client-side handler:

| Command | Error string |
|---|---|
| `view` | `The path {path} does not exist. Please provide a valid path.` |
| `str_replace` | `Error: The path {path} does not exist. Please provide a valid path.` |
| `insert`, `delete` | `Error: The path {path} does not exist` |
| `rename` | `Error: The path {old_path} does not exist` |